**Finding out which tool and arguments a hook is looking at**

Inspecting a shell command in a `PreToolUse` hook means knowing which tool was called and what it was given. The Claude Agent SDK for Python delivers both in the first of three parameters that a hook receives. Write the hook, a function invoked by the Claude Code application and used with `ClaudeSDKClient`, as `async def` with all three. The tool's identity sits under the `"tool_name"` key and its arguments under `"tool_input"`, both in `input_data`, which is followed by `tool_use_id` and `context`.

```python
async def check_bash_command(input_data, tool_use_id, context):
    if input_data["tool_name"] == "Bash":
        tool_input = input_data["tool_input"]
        print(tool_input.get("command", ""))
    return {}
```